After moving his organization's Claude screening service to a new server, Farid wants confirmation that traffic now points there. His script compares the full address he configured with the one in the activity records, and the comparison fails every time.

The record is the Compliance API's `inference_hooks_config_updated` activity, available from `GET /v1/compliance/activities`. Its `webhook_url` field describes the endpoint that Inference hooks sends prompts, responses and files or their details to after the change. It holds only the scheme and host, for example `https://hooks.example.com`. The port, path and query are never included, so Farid should compare scheme and host alone.

His script must also accept an empty value. The field is empty when the address cannot be shown safely, and on activities recorded before it was limited to scheme and host.